**Claude's review passed on my PR, yet Claude Approvals still wants two people. I edited a file in `.claude/`. Why didn't the one-person shortcut kick in?**

Your file matches two rules, and when several rules match a changed file, Claude Approvals uses the strictest of the verdicts that apply.

In the starter policy, the first rule matches everything (`"**"`) and drops to one person when Claude's review passes. The second rule has no such override:

```yaml
  - purpose: "A change in a .claude folder takes two people."
    paths: ["**/.claude/**"]
    nested: inherit
    verdict: { claude: comments, seats: 2 }
```

With the policy enforced, two seats is stricter than one, so two people are required. The pattern `**/.claude/**` reaches files under any `.claude/` directory, and that includes the policy file `.claude/approvals.yml` itself.